Litigation holds and other preservation obligations are to be raised at once when Claude prepares a rapid briefing on a developing legal situation. Privilege gets attention as well: Claude notes the considerations and applies an attorney-client privileged / work product marking to the brief when that is appropriate, so the label is conditional. Both directions come from the incident mode of the `/brief` skill, which ships in the legal plugin of Anthropic's knowledge-work-plugins repository.